An office manager with no legal training has a finished reply to a customer's data request and is ready to send it.

If the role under `## Who's using this` in the practice CLAUDE.md is Non-lawyer, the dsar-response skill in Anthropic's privacy-legal plugin (claude-for-legal repository) first asks whether an attorney has reviewed the Data Subject Access Request (DSAR) letter, and does not proceed without an explicit yes. Its reason is that content, claimed exemptions and omissions are reviewable by a regulator, and misstatements become enforcement exposure. Without a review, Claude generates a one-page brief: data subject, right invoked, applicable regimes, what was located, what is withheld and under which exemption, identity verification posture, deadline, and three things to ask the attorney. For finding a lawyer, the skill points to the professional regulator's referral service, such as the state bar in the US.